**Q: Did the non-beta version of structured outputs actually improve anything, or did Anthropic just drop the label? I mostly use Claude Haiku 4.5.**

It came with real changes. The January 29, 2026 release that took structured outputs (guaranteed schema conformance for Claude's responses) out of beta on the Claude API included expanded schema support, improved grammar compilation latency, and a simplified integration path with no beta header required.

Your model was covered. The release applied to Claude Haiku 4.5, Claude Sonnet 4.5, and Claude Opus 4.5. Haiku 4.5 had joined earlier, gaining structured outputs support on December 4, 2025. The feature stayed in beta on Amazon Bedrock and Microsoft Foundry at the time of the January release.